A team lead worries that the AI assistant in her incident channel will rebuild a theory from scratch each time a deploy misbehaves, even when the team has solved that failure before. Anthropic's On-Call Kit covers this in its deploy-rollout triage reference, which Claude uses when triaging deploy and rollout problems. Under "Known causes," the reference tells Claude to check `lessons.md` for entries tagged `#deploy-rollout` before theorizing. The `lessons.md` file holds what was learned from earlier incidents, and its entries graduate into the reference by pull request over time. The order matters: past findings for this class of problem are read first, and a new hypothesis comes afterward. For the team lead, the practical step is to make sure deploy and rollout lessons carry the `#deploy-rollout` tag so that check finds them.